**Q: Just confirming before I roll this out to my team: whatever the litigation-legal plugin produces still needs a lawyer's sign-off, right?**

Right. The README of the Litigation Counsel Plugin (litigation-legal, in Anthropic's anthropics/claude-for-legal repository) states: "Every output is a draft for attorney review — cited, flagged, and gated — not a legal conclusion." It divides the labor in two. The plugin reads the documents, applies your playbook, finds the issues and drafts the memo. A lawyer then reviews, verifies and decides. That division covers every output the plugin generates, not just some of them.